**Feature detection without version comparison in the Agent SDK**

Parsing `claude_code_version` is not the recommended way for a TypeScript Agent SDK application to decide whether the Claude Code CLI supports a protocol behavior. Look for that behavior's name in the list on the init message, `SDKSystemMessage.capabilities`. Unfamiliar entries should be ignored, since the list is an open set. CLIs older than Claude Code v2.1.205 omit the field entirely, so handle `undefined`.

```typescript
import { query } from "@anthropic-ai/claude-agent-sdk";

for await (const message of query({ prompt: "Hello" })) {
  if (message.type === "system" && message.subtype === "init") {
    const hasReceipt =
      message.capabilities?.includes("interrupt_receipt_v1") ?? false;
    console.log(hasReceipt);
  }
}
```